`default` in a Claude Managed Agents trace link stands for the Default workspace. The link combines a workspace segment with the session ID, and Go code can print it once `client.Beta.Sessions.New` has returned `session`. If the API key belongs to any other workspace, replace `default` with that workspace's ID.

```go
fmt.Printf("Trace: https://platform.claude.com/workspaces/default/agents/sessions/%s\n", session.ID)
```